**One credential for all the Environments Work calls?**

*I'm filling in a secrets table for our self-hosted Claude Managed Agents setup and hoped for a single row.*

You need two rows, because these beta endpoints accept different keys:

| Endpoint | Organization API key | Environment key |
| --- | --- | --- |
| Queue statistics | Accepted | Accepted |
| Stop | Accepted | Accepted |
| List Work Items | Rejected | Required |

List Work Items takes the environment key as `Authorization: Bearer $ANTHROPIC_ENVIRONMENT_KEY`.

For statistics and stop, use the organization API key and make the calls from outside the worker host. Never set `ANTHROPIC_API_KEY` on the worker host itself: doing so exposes an organization-scoped credential to the agent's tool calls.